`request-id` is the response header from which the Anthropic Python SDK sets `_request_id`, a property on the object that most methods, such as `client.messages.create()`, return. Include its value when reporting a request to Anthropic.

```python
from anthropic import Anthropic

client = Anthropic()

message = client.messages.create(
    max_tokens=1024,
    messages=[{"role": "user", "content": "Hello, Claude"}],
    model="claude-opus-5-6",
)
print(message._request_id)  # for example, req_018EeWyXxfu5pfWkrYcMdjWG
```

The property is public in spite of its `_` prefix. Other properties, methods and modules with that prefix are private unless documented otherwise.